**Making sure Claude never merges a pull request**

Telling Claude in Slack "I do the approving and merging" is recommended, yet those words can't guarantee the outcome, because Claude may lose track of an instruction written into a task. A guarantee requires a setting on GitHub that binds Claude too. For pull requests that Claude Tag works on, that setting is a branch protection rule limiting who is allowed to merge. Use both together: the wording communicates what you want, and the rule makes it hold.